Four jobs come up when building a shopping or merchant agent on the packages in anthropics/commerce-agents, and each has its own Claude Code command. Starting a new agent uses `/scaffold-commerce-agent`. Extending one by a single flow uses `/add-commerce-flow <flow>`. Creating the eval suite uses `/author-commerce-evals`. Checking an agent already in use against the reference uses `/review-commerce-agent`. Together these make up the full command set of Anthropic's commerce-builder plugin.